A bike-repair shop's quoting bot checks parts stock, then supplier prices, then the mechanics' calendar. It runs on Claude Haiku 4.5 with `thinking: {"type": "enabled", "budget_tokens": 10000}`, and the owner wants Claude to rethink when a part turns out to be unavailable.

That setting is manual extended thinking. To make Claude reason between tool calls in this mode, known as interleaved thinking, add the beta header `interleaved-thinking-2025-05-14` to the Claude API request.

The header works on four models, each with its own status:

- Claude Haiku 4.5 (`claude-haiku-4-5-20251001`).
- Claude Sonnet 4.6, where the header is deprecated and adaptive thinking is also available.
- Claude Opus 4.5, a model deprecated on Anthropic-operated platforms.
- Claude Sonnet 4.5, a model retired except on Amazon Bedrock (`bedrock-runtime`).

Adaptive thinking needs no header, since it interleaves automatically.